The cold-start-interview skill in the commercial-legal plugin, from Anthropic's claude-for-legal repository, tells Claude to calibrate Part 2, the playbook, to the side chosen in Part 1 and to frame every question in that side's voice. Sales-side questions concern the position the company offers on its own paper ("what cap do we offer"). Purchasing-side questions concern the position it accepts from counterparties ("what cap do we accept from vendors"). The instruction on combining them is short: "Never mix."